`skills` is the frontmatter field that preloads Skills into a Claude Code subagent's context when the subagent starts. Claude Code injects the full content of each listed skill, not only its description. Use this field for preloading instead of adding `Skill` to the `tools` field. The list isn't a limit on what the subagent can reach: project, user and plugin skills that you didn't list remain available to it through the Skill tool.